**Pre-approving tool calls in the Claude Agent SDK**

Some tool calls can be approved ahead of time in a Claude Agent SDK session by listing the tools in the options object. An agent that summarizes a repository's open TODOs, for example, might have `Read`, `Glob` and `Grep` pre-approved. Unlisted tools remain available to the agent, so this list is not a way to hide them. TypeScript calls the option `allowedTools`, and Python calls it `allowed_tools`.

```typescript
const options = {
  allowedTools: ["Read", "Glob", "Grep"],
};
```